**I'm building a transcript viewer for sessions on Claude Platform on AWS. Do events, resources and threads each need their own read permission?**

One IAM action, `GetSession`, covers them all. It authorizes reading session metadata, session resources and the event stream, which is the conversation history:

```text
GET /v1/sessions/{id}/events
GET /v1/sessions/{id}/events/stream
```

It also covers session threads, including each thread's `/events` and `/stream` routes.

Your viewer's role may already have it through a managed policy. The `Get*` wildcards in `AnthropicReadOnlyAccess`, `AnthropicInferenceAccess` and `AnthropicLimitedAccess` match it, and `AnthropicSelfHostedEnvironmentAccess` grants `GetSession` explicitly.